`permissionPolicy` in Java and PHP, `PermissionPolicy` in C# and Go, and `permission_policy` elsewhere name the same Claude Managed Agents (beta) setting. It applies to an individual tool and takes `always_allow`, `always_ask`, or `auto`. The setting replaces two Claude Agent SDK options, `permission_mode` and `can_use_tool` (`permissionMode` and `canUseTool` in TypeScript). Whenever a call pauses for your approval, your client responds by sending a `user.tool_confirmation` event.